Marisol builds an internal chat bot for a property management firm. Staff keep typing channel names and coworkers' names by hand, and the typos break her bot. She wants people to choose from options shown to them instead of typing.

A dropdown, also called a select, fits this need. The partner-built Zoom plugin for Claude, in the anthropics/knowledge-work-plugins GitHub repository, includes a team-chat skill with an example titled "Dropdown Selects (Chatbot API)". According to that example, dropdowns in Zoom's Chatbot API can be used for three things: picking a channel, selecting a user, or selecting from a fixed list.

Marisol's cases match all three. One dropdown lets staff pick the channel for a notice, another lets them select the user who takes a repair, and a fixed list covers priority levels that she defines.